# Code review: one shell function meant for every organization

A pull request added this helper for the Compliance API, Anthropic's API for auditing Claude activity. Its description said the function would work "for all our Claude organizations and all endpoints."

```bash
latest_activity() {
  curl --fail-with-body -sS \
    "https://api.anthropic.com/v1/compliance/activities?limit=1" \
    -H "x-api-key: $ANTHROPIC_COMPLIANCE_ACCESS_KEY" \
    -H "anthropic-version: 2026-10-21"
}
```

**The request itself: approved.** It returns the most recent activity event for any key holding the `read:compliance_activities` scope. The path falls under `/v1/compliance/*`, where every endpoint lives, the `anthropic-version` header is present as each request needs, and the key travels in `x-api-key` to `https://api.anthropic.com`. That is the right pattern for organizations with a Compliance Access Key or an Admin API key.

**"All organizations": change requested.** Two platforms never create those keys. A Claude Platform on AWS organization reads the Activity Feed, or calls the Safety Cases API, through that platform's own base URL and credentials. A Claude Models on Google Cloud (Anthropic managed) organization also relies on its platform's credentials, and uses the platform's base URL with the workspace left off. The hardcoded host and header cannot serve either one.

**"All endpoints": change requested.** Swapping the path is not enough, because reach depends on the credential's type and scopes. The Safety Case endpoints accept only some Compliance Access Keys and Console Admin API keys. Reading a flagged message takes an access token rather than a key. Every other endpoint needs a Compliance Access Key with the scope that matches it.

The reviewer suggested keeping the function as written and narrowing its description to Activity Feed reads for key-based organizations.